**I've been quitting and relaunching Claude Code after every tweak to my `SKILL.md`. Is there a faster loop?**

You can skip the restarts. Claude Code watches skill directories for file changes and picks up an added, edited, or removed skill within the session you're already in. The watched locations are `~/.claude/skills/`, the project's `.claude/skills/`, and a `.claude/skills/` folder inside a directory added with `--add-dir`.

Bare mode is the exception, as Claude Code doesn't watch skill directories there. Should a newly created skill fail to show up, run:

```
/reload-skills
```